**Worked example: tracing a Zoom session-join callback into C#**

The partner-built Zoom plugin's "SDK Wrappers and GUI Integration" guide, in Anthropic's knowledge-work-plugins repository, shows how a native Zoom SDK callback becomes a C# event. The work happens in the C++/CLI wrapper layer (`zoom_sdk_dotnet_wrap.dll`), which combines managed ref classes with `^` handles, native C++ classes calling the SDK, and event bridging from `std::bind` to C# delegates. The trace below follows one event through that bridge.

**Step 1: binding.** `ZoomSDKManager::BindEvents()` assigns the SDK's session-join callback:

```cpp
ZOOM_SDK::GetSessionService().m_cbonSessionJoin = 
    std::bind(&NativeEventHandler::onSessionJoin, &NativeEventHandler::GetInst());
```

**Step 2: the unmanaged handler.** `NativeEventHandler` is a native singleton, obtained through a static `GetInst()`. When the callback fires, its `onSessionJoin()` method forwards to the managed wrapper:

```cpp
void onSessionJoin() {
    ZoomSDKManager::Instance->OnSessionStatusChanged("Joined", "Session joined successfully");
}
```

**Step 3: the managed bridge.** The wrapper's header declares a delegate that is callable from C#, and `ZoomSDKManager` declares an event of that type plus a bridge method that raises it:

```cpp
public delegate void SessionStatusChangedHandler(String^ status, String^ message);

event SessionStatusChangedHandler^ SessionStatusChanged;

void OnSessionStatusChanged(String^ status, String^ message) {
    SessionStatusChanged(status, message);
}
```

**Result.** A C# subscriber to `SessionStatusChanged` receives the status "Joined" and the message "Session joined successfully". The full path has four stops: the native callback `m_cbonSessionJoin`, the unmanaged `NativeEventHandler::onSessionJoin`, the managed `ZoomSDKManager::OnSessionStatusChanged`, and the `SessionStatusChanged` event.